Issuing a scoped credential for Claude's Compliance API ends with a secret that you can view in full a single time. It belongs in a secrets manager, not in a source repository or the configuration of a SIEM forwarder. To get there, open `claude.ai/admin-settings/api-access`, find **Keys**, choose **Create key**, enter a name, pick at least one scope, and confirm with **Create**. The `sk-ant-api01-` value that appears is the secret of your new Compliance Access Key.